"What do we actually know about how this model was tested for safety?" asks the product owner of a home-repair advice app. The app runs on Claude Opus 4.8, and so far the developer's only answer is a spreadsheet of thirty tricky prompts he tried by hand one afternoon.

The document that addresses the question is the Claude Opus 4.8 system card. It covers the safety evaluations and the deployment decisions for Claude Opus 4.8, and it is published on Anthropic's site:

https://www.anthropic.com/claude-opus-4-8-system-card

The developer can send that link to the product owner along with his own spreadsheet. This system card is about Claude Opus 4.8 specifically. It is also a different document from the similarly named system prompt, which is what Claude Opus 4.8 uses on claude.ai and the Claude apps.